**Bringing an existing runner to `/claude-api hillclimb`**

*We have a working eval script for our Claude API app already. Anything extra to verify because it's ours?*

Two things, both before round 1. First, confirm which model served the requests by running one smoke case and reading `model` from the response rather than from your config. Second, confirm how request retries behave: they should back off with jitter (randomized variation in the wait), and they should be counted, not absorbed out of sight. `runner-scaffold.mjs` asserts both of these by default, so evals built on it start with the checks in place. A user-supplied runner carries no such guarantee and has to be checked explicitly.